`meetingNumber` and `passWord` are payload fields of Zoom's Meeting SDK, and the Zoom plugin's Android Video SDK skill warns against using them in Video SDK flows. Its wording is: "Do not use Meeting SDK payload fields (`meetingNumber`, `passWord`) in Video SDK flows." An Android app built on the Video SDK joins a session with a `sessionName` and a short-lived token that the backend generates.